Hiro, a platform engineer at a travel booking site, is planning a tool that adds, inspects, changes and removes service accounts in his organization's workspaces. He wants to know which credential to prepare and whether it differs from call to call. It does not. All five Claude API workspace service account endpoints (List, Create, Get, Update and Delete Service Account Workspace Member) require an OAuth access token with the `org:admin` scope.

There are two ways to get that token. One is to run this command:

```
ant auth login --scope org:admin
```

The other is a workload identity federation (WIF) rule. If Hiro already holds an Admin API key, it will not serve for this tool, because none of the five endpoints accepts Admin API keys.